**Pausing for background work when Claude has called only `wait`**

Picture a test run started through Claude's async tools on the Messages API. The tests are still going, and the next response contains a call to `wait` and to no other tool. The application does not reply yet. It pauses until one of two things happens: a running call completes, or the time limit runs out. At that point it sends one `user` message with the answer to `wait` plus the late results, meaning outcomes of calls that finished in the background. This deliberate delay is called holding the wait call.